**SCIM provisioning and related modes: three Admin API writes at stake**

SCIM provisioning, JIT provisioning and the advanced modes each hand part of a Claude Enterprise organization's user management to its identity provider. The Admin API answers 400 to the write that overlaps with that part:

| The identity provider handles | Modes | Write that returns 400 |
| --- | --- | --- |
| Automatic user provisioning | JIT or SCIM | Invite creation |
| Roles | Advanced SSO (single sign-on) or advanced SCIM provisioning | Role updates |
| Membership | SCIM provisioning | Member removals |

Read requests are not blocked in any of these modes.